**Having Claude run and check an app inside Claude Desktop**

A developer who wants Claude to confirm that a change works, by running the app rather than only editing code, can ask for a preview whenever they like in the Code tab of Claude Desktop. Claude launches a dev server and loads it in the Browser pane. The approach isn't limited to web frontends: with a backend server, Claude exercises API endpoints, looks at server logs, and works through issues that turn up. This preview capability doesn't apply in an SSH session, where Claude can't open the app in that pane.